**Slightly nervous question: if my agent goes off track while cleaning a dataset, could it overwrite the file I uploaded?**

It can't. Files mounted in a Claude Managed Agents sandbox (a beta feature) are read-only copies. The agent is able to read them, but it cannot modify the original uploaded file.

Suppose you upload `data.csv` through the Files API and mount it with a `mount_path` of `/data.csv`. The agent sees a copy at `/mnt/session/uploads/data.csv`, and that instance in the session gets a new `file_id` of its own. Your upload keeps its contents. These session copies also don't count against your storage limits. When the agent cleans the data, it saves the result under a different path in the sandbox.